A father planning his daughter's seventh birthday party has several lettering ideas at once. He wants something bright for the front door, a quiet activity for each guest, and large letters to put up above the cake table. He wonders whether one tool can cover all of it.

The Bubble Letter Generator plugin for Claude lists four forms for its bubble letters: a colored sign, graffiti style, a page to color in for each name, and letters to cut out for a wall. His plans line up with three of them. The front door gets a colored sign. The guest list becomes coloring pages, one for every child's name. The display above the table uses the cut-out letters. The fourth form, graffiti style, is available if his daughter prefers that look.